A buy-side analyst covers a retailer that reports earnings next week. Her portfolio manager wants something short enough to print and read on the train, and she does not have a day to build it by hand.

The `earnings-preview-single` skill is made for this job. It belongs to the partner-built S&P Global plugin in Anthropic's `anthropics/financial-services` GitHub repository, in the folder `plugins/partner-built/spglobal/skills/earnings-preview-beta`. The skill generates a concise equity research earnings preview for one company. It analyzes the most recent earnings transcript, the competitor landscape, valuation and recent news, then outputs a self-contained HTML report targeting 4-5 printed pages.

She supplies a single company ticker, which the skill parses from `$ARGUMENTS`. The plugin's README says its skills are provided as-is and that generated outputs and data are not guaranteed to be correct, so she should verify the report before forwarding it.